**An Anthropic Webinar on Making Claude a Regular Part of Office Work**

"Best Practices: Claude for Excel and Claude for PowerPoint" is a webinar that Anthropic offers on demand. It is meant for professionals who are ready to move beyond one-off prompts and want Claude to be a reliable part of how they work, from the first draft to the final deliverable. The stated focus is on the habits, setups and techniques that turn Claude from a helpful tool into what Anthropic calls "a true workflow accelerator."

One topic concerns preparation. The webinar teaches how to set up files so that Claude understands a user's templates, slide masters and data structures from the start. The aim is output that fits the workflow a person already has, instead of output that needs heavy cleanup afterward.

A second topic is how requests are written, which Anthropic describes as learning "to prompt with intent." The session moves from basic requests to techniques with three purposes: targeting specific slides or cells, chaining edits without losing context, and getting results that match an organization's standards and voice.

Another topic extends the work beyond the files themselves. Connectors link Claude to tools a person already uses, and Anthropic names Google Drive and Gmail among dozens of other enterprise tools. With them, users can bring live data and context directly into decks and spreadsheets without switching between apps.

The featured speakers, all from Anthropic, are Dan Mason and Lina Moufarreh of Applied AI, Emily Gray of GTM, and Nicholas Lin, Head of Product for Financial Services.